On a machine with few tools installed, a mainframe programmer wants her COBOL batch system sized up and asks whether the missing code counter blocks the job. It does not. The inventory step of `modernize-assess`, in the code-modernization plugin for Claude Code, prefers `scc` and has two fallbacks.

Without `scc`, Claude runs `cloc legacy/$system` (where `$system` is the system's name) and computes the COCOMO index, a relative size measure, itself as `2.94 × KSLOC^1.10`, with KSLOC meaning thousands of source lines. Without `cloc` too, it counts lines by file extension with `find` + `wc -l` and ranks complexity by decision keywords. For COBOL those are `IF`, `EVALUATE` and `PERFORM`; for C-family languages they are `if`, `for`, `while`, `case` and `catch`. The command tells Claude to say which tool it used.